A bike-rental startup let a coding assistant audit the test cases for its Claude API booking helper. The report came back organized and thorough, every checklist item addressed, and the founder wonders whether there is any reason to open the case file herself.

There is. During an eval audit, Claude Platform's eval guidance recommends that the person who owns the eval read a handful of raw cases directly, in addition to the close read of twenty to fifty sampled cases that the audit performs. A second pair of human eyes on raw cases catches things that no checklist does.

The request is small: a handful of cases, not the whole set. She opens a few in their raw form, with the prompt and the reference answer side by side, and reads them as someone who knows how the rental business works. Anything odd goes back into the audit's findings.